**Q: My understanding is that SlickTrip finds the fare in Claude but I pay somebody else for it. Is that correct?**

That is correct. SlickTrip, a travel plugin in the Claude marketplace, does not sell tickets and takes no payment. Its part is searching prices and alerting you to drops. When you are ready to buy, it lists the sellers currently offering that itinerary or stay, then hands you to the airline's or seller's own checkout. The same arrangement applies to flights and to hotels, so the purchase is completed with whichever airline or seller you choose.